**Reading one run's results from append-only MongoDB collections**

To see what a single Claude Managed Agents session decided in the Claude Cookbook's fraud-review agent for MongoDB Atlas, the query has to be limited by time, because `audit_events` and `transaction_decisions` only ever gain documents. The two collections name their time fields differently: audit events use `timestamp`, and decisions use `created_at`. Each `pymongo` filter applies `$gte` to a value taken with `datetime.now(UTC)` before the event stream is opened, which the Python example stores as `run_start`.

```python
audit_filter = {"timestamp": {"$gte": run_start}}
decision_filter = {"created_at": {"$gte": run_start}}
```